"What's the request latency for my checkout service?" is the kind of question a Grafana user can ask without writing query syntax. The relevant metrics are located automatically, and a suitable query is constructed from the request. Generating PromQL and LogQL queries from natural language in this way is a capability of Grafana Assistant, the multi-agent assistant that Grafana Labs built on Claude.